**Troubleshooting: an older project still uses the Claude Code SDK packages**

*Symptom.* You inherit an application whose dependencies are the Claude Code SDK packages, while the current Claude Code docs talk about the Claude Agent SDK. You are unsure whether the project has a path forward.

*Explanation.* It does. The Claude Agent SDK is the library that runs the Claude Code binary from a Python or TypeScript application, with capabilities such as built-in tools, permissions, sessions and hooks. Code written against the Claude Code SDK packages can be migrated to it.

*What to do.*

1. Read the Migration guide in the Agent SDK docs. Its subject is the move from the Claude Code SDK packages to the Agent SDK, so rely on it for the steps instead of guessing at them.
2. Keep the API reference for your language open while you edit. There are two: one for the TypeScript SDK and one for the Python SDK. Both are full references, and both include examples.
3. Compare your migrated code with sample applications. The example agents in the anthropics/claude-agent-sdk-demos repository on GitHub (https://github.com/anthropics/claude-agent-sdk-demos) are demo apps intended for local development.

*If something still looks broken.* Bugs in the SDK itself are reported on GitHub, at https://github.com/anthropics/claude-agent-sdk-typescript/issues for TypeScript and https://github.com/anthropics/claude-agent-sdk-python/issues for Python.